**A 400 on requests that run calculations**

Farm cooperatives use an irrigation planning app and cover their Claude usage through their own Claude organizations. Ordinary questions work. Since the developer added a feature in which Claude runs code to compute watering schedules, those requests fail with a 400.

The cooperatives pay through Linked billing, a beta feature of Claude Platform OAuth in which the app chooses on each Claude API request whether it or the customer pays. The Messages API (`/v1/messages`) can bill a customer, with one exception: a request that bills a customer can't use billable code execution features, and the API refuses it with a 400.

The fix is to send the schedule requests as ones the app's own organization pays for, with `bill_to` set to `self` or without `billing_policy`. That option isn't open to an organization that Anthropic has limited to billing customers.